**Where `read:compliance_org_data` stops**

`read:compliance_org_data` on a Compliance Access Key opens the read endpoints of two Admin API parts, the Plugins API and the Connectors API, for as long as the Compliance API is on. The Connectors API is in beta for Claude Enterprise organizations and isn't offered with HIPAA readiness enabled. The scope doesn't extend to the Activity Feed, the log of events such as connector request decisions. Reading that feed calls for `read:compliance_activities` or `read:org_audit`.